Using direct quotes for factual grounding is a technique for reducing hallucinations, the incorrect or context-inconsistent text that Claude can sometimes generate. It applies to tasks involving long documents, meaning more than 20k tokens. The prompt asks Claude to extract word-for-word quotes before it performs the task itself, which anchors the response in what the document actually says.